Over several weeks, a genealogy service's assistant uses web search and web fetch to trace a family line. Findings such as a ruled-out parish or a confirmed birth year vanish whenever a fresh conversation begins. The developer wants them kept, but worries that a fix might alter searches that already work.

The memory tool in the Claude API is orthogonal to other tools: adding it doesn't change how they behave. It gives Claude a place to write down facts and retrieve them later, facts that would otherwise be lost when the context window resets. Search and fetch continue to do the work. The developer adds one entry to the existing array:

```json
{
  "tools": [
    { "type": "memory_20250818", "name": "memory" },
    { "type": "web_search_20260209", "name": "web_search" },
    { "type": "web_fetch_20260209", "name": "web_fetch" }
  ]
}
```